Half the comments in a wedding-planning app's codebase read like `# use opus here` or `# sonnet is fine`, left by a contractor who never wrote a version number. The developer wiring up the Claude API needs exact model IDs for the speech-drafting feature and the seating-chart helper.

On Claude Platform, a family name with no version resolves to one specific model. Plain "opus" means Claude Opus 5.6, and plain "sonnet" means Claude Sonnet 5.6. In Python:

```python
SPEECH_MODEL = "claude-opus-5-6"     # "opus" or "opus 5.6"
SEATING_MODEL = "claude-sonnet-5-6"  # "sonnet" or "sonnet 5.6"
```

Had the contractor spelled out "opus 5.6" or "sonnet 5.6", the IDs would be the same two. A different version number changes the answer: "opus 5", for instance, is `claude-opus-5`. The bare words "opus" and "sonnet" are only nicknames, so the code has to carry the full ID strings.